**I'm restoring old Claude for M365 chats on Windows. There's a folder called just `https_pivot.claude.ai_0`, with no suffix. Its name doesn't clash with the folders I'm copying in, so I can leave it alone, right?**

No, rename it with `.bak` like the others. A folder named exactly `https_pivot.claude.ai_0` holds the add-in's store in the newer format. A store in the older format is a pair of folders ending in `.indexeddb.leveldb` and `.indexeddb.blob`.

If you copy the earlier store's folders in beside the newer-format folder, the WebView2 runtime can delete that newer-format store the next time the Claude pane opens. With Office closed, rename it to `https_pivot.claude.ai_0.bak`, check that the rename worked, and only then copy the earlier store into `Default\IndexedDB`.